A technology reporter is drafting a story on how different countries handle children's data and the checking of users' ages. His editor will not run a legal claim unless it points to an actual law, and the story spans many countries.

k-ID's neimo., a plugin in the Claude marketplace, is aimed at this kind of question. Its listing reads: "Answer any kids' privacy or age-assurance question for 200+ markets, with the law cited." Age assurance means establishing how old a user is. Two parts of that claim bear on the reporter's problem. The stated reach of 200+ markets addresses the breadth of his story, and the cited law gives his editor something to check.

He can add neimo. through the "Add to Claude" link on its marketplace page and then put his kids' privacy and age-assurance questions to it, market by market.